For three days, a city parking app's permit assistant ran on the new Claude model. Then a colleague rolled out an unrelated infrastructure change, and new conversations were on the previous model again. Nobody had touched the assistant on purpose.

The assistant is an agent in Claude Managed Agents (beta), and the team manages it with the Terraform provider. The upgrade had been sent straight to the API and never recorded in the agent's resource, so the next `terraform apply` changed the model back.

To make the upgrade last, put the `model` object in that resource. It holds the new model's ID and each chosen setting, such as `effort` or an `inference_geo` pin, since omitted settings reset when the model changes. The `ant apply` workflow reacts differently to the same mistake: after an outside update it refuses to run instead of reverting.